Two Claude Code plugins can conflict with each other, and most of the recommended remedies concern naming. An author picks component names that are unique and descriptive, adds the plugin name as a namespace on commands where that is needed, and considers a prefix for commands with related functionality. The remaining remedy is documentation: potential conflicts get described in the plugin's README. Anthropic gives this advice under "Conflicts between plugins" in the plugin-structure skill of its plugin-dev plugin.